Records held in software that supports regulated life sciences development and manufacturing should stay attributable, legible, contemporaneous, original and accurate. Keeping them that way is a matter of data integrity, one of the measures Anthropic names for compliance with Good Practice (GxP) expectations and 21 CFR Part 11. The standard that Anthropic's Enterprise AI Transformation Guide for Life Sciences sets for this purpose is the ALCOA+ principles.